Node.js 18.x is the compatible LTS version used when Node.js is auto-installed during setup of the Claude Code CLI in a dev container. The listed systems on which that automatic step works are Debian/Ubuntu, Alpine, Fedora, RHEL and CentOS, and the step is only a best-effort attempt. It belongs to Anthropic's claude-code devcontainer feature, kept in the GitHub repository anthropics/devcontainer-features.